**Q: We have prod and staging EKS clusters, GitHub Actions, and six teams. Do I register an issuer for every team?**

Split issuers by environment and use rules for teams. In Workload Identity Federation for the Claude API, a federation issuer registers an OIDC identity provider, and you typically create one for each environment. Your production EKS cluster, staging cluster, and GitHub Actions would be three separate issuers. A federation rule binds an issuer to a service account, and one issuer can carry many rules, such as one for each team, namespace, or permission level. Your six teams can be handled as rules under those three issuers.